**Cache clock in the Claude Code VS Code extension shows an icon but no number. Meaning?**

The prompt cache clock appears without minutes in two situations: the countdown has run out, or the conversation was just compacted. It stays that way until the next response.

When the countdown has ended, the cache has likely expired. Expect that the response to your next message can be slower and more expensive while the cache rebuilds.

If the five-minute lifetime (TTL) keeps lapsing between your messages, choose the TTL yourself. For the main conversation, set the `promptCacheTtl` setting or the `CLAUDE_CODE_PROMPT_CACHE_TTL` environment variable to `1h`. Both controls require Claude Code v2.1.242 or later and accept only `5m` or `1h`.